**Showing only pending spend limit increase requests in Claude Enterprise**

To fetch just the unresolved requests, 50 to a page, append `?status[]=pending&limit=50` to `GET /v1/organizations/spend_limit_increase_requests`. Without a status filter, all statuses are returned, and repeating `status[]` combines `pending`, `approved`, and `denied` as needed. Narrowing to particular requesters is done by passing their `user_...` IDs in `actor_ids[]`. Page size runs from 1 to 1000 through `limit` and is 20 if unset. The next batch comes from sending the earlier response's `next_page` as `page`. This Claude Enterprise Admin API is a public beta requiring an Enterprise plan with usage credits enabled.